**Q: We planned for one number of eval cases, but the dry run picked up a slightly different count. Log a warning and carry on?**

Stop. In eval hill-climbing for a Claude-powered app, where each round reruns a fixed eval under a plan approved before the loop began, a dry run that resolves a different case count than the plan is a stop, not a warning.

This check is one of the gates before a round's full pass. Have the runner print the scope it actually resolved:

```
case count × reps × model × estimated cost
```

Compare that printout with the approved plan, where reps means repeated runs per case. Launch the pass only once the mismatch is sorted out.